When a report generator on the Claude API returns several paragraphs and the application uses only a few fields, the extra text is time spent waiting. Asking for a defined output shape or using structured outputs shortens the reply, and an agent can also stop narrating between tool calls. These are the output-token levers. Check that the chosen shape still holds everything the task requires, and remember that an agent's later steps can turn out differently once its replies get shorter.